**Keeping `initialize`-based MCP clients working**

A Model Context Protocol (MCP) server can go on answering `initialize` and serve the client under whichever older revision was negotiated, while also supporting revision `2026-07-28` and later. Such a server is called dual-era, and clients on `2025-11-25` or earlier, known as legacy clients, connect to it successfully. Where both ends use only the handshake, the connection also works, but the legacy revision governs it and the `2026-07-28` versioning rules do not cover it.